`Error: Cask 'claude-code@latest' is not installed.` appears when you run `brew upgrade --cask claude-code@latest` but that cask isn't the one on your machine. Homebrew offers two Claude Code casks, `claude-code` and `claude-code@latest`. This command shows which one you have:

```bash
brew list --cask | grep claude-code
```

Upgrade the cask that it prints. Empty output means neither cask is installed.